`source`, an argument of the `file` block on `anthropic_skill` in the Anthropic Terraform provider (beta), takes the path of a file on disk. For a file supplied this way, Terraform state records only its hash.

```hcl
file {
  path   = "my-skill/SKILL.md"
  source = "my-skill/SKILL.md"
}
```

The alternative, `content`, holds text written in the configuration, and state stores that text. Each `file` block sets exactly one of the two.